Specialty and insurance carrier are the two search criteria that Rula's Claude marketplace listing names for finding a licensed mental healthcare provider. A person searches on them, browses providers who fit their needs, and, according to Rula, may be seen as soon as the following day, although location and insurance affect what is available. This search is offered in Claude through the Rula Connector, which is not meant for emergency use.